**`shared.subject`, `shared.standard_code` and `shared.standard_text`**

Three keys in `differentiation.json` identify the subject and standard of a social studies lesson adapted by the `k12-lesson-differentiation` skill from the anthropics/k12-teacher-skills repository. The subject key takes a fixed value:

```
shared.subject: "Social Studies"
```

`shared.standard_code` and `shared.standard_text` hold the standard the lesson addresses, either a C3 standard or a state standard, copied verbatim. C3 refers to the C3 Framework, which the skill's social studies reference describes as an inquiry design framework.